**Precautions before a large bounding-box run with Claude**

*We're about to push a big pile of images through the Claude API for region detection. How much can I trust the boxes, and what should I do first?*

Don't treat them as guaranteed, because Claude's spatial reasoning has limits. Two practices give you the best accuracy. First, spell out the coordinate format in the prompt, for example `[x1, y1, x2, y2]` as top-left and bottom-right corners in pixel coordinates. Second, spot-check visually before you scale up: take some results, draw the boxes over the images, and see whether they land on the intended elements. Start the full run after that sample looks right.